**Object Lock, key rotation, deletion window: what does the EFS Terraform set?**

The Enterprise Frontier Safeguards (EFS) file creates the Amazon S3 bucket with `object_lock_enabled = false`, `force_destroy = false` and the tag `anthropic-efs-template-version` set to `2`. Its KMS key uses:

```hcl
enable_key_rotation      = true
customer_master_key_spec = "SYMMETRIC_DEFAULT"
deletion_window_in_days  = 30
```

So rotation is on and the deletion window is 30 days. The key policy has two statements. One gives the root of the owning AWS account `kms:*`. The other lets the S3 service call `kms:GenerateDataKey` to encrypt inventory reports, restricted to that account and that bucket.